# Delight.ai: AI Agents for Customer Support

Delight.ai is a software startup in North America and the subject of a Claude Code case study in which AWS is listed as the partner. It builds AI agents for customer support on top of Sendbird's messaging, voice, and video infrastructure, which handles 7 billion monthly conversations for enterprise companies. Claude is the primary model behind its AI concierge. That concierge resolves complex, high-stakes interactions in retail, travel, B2B SaaS, and marketplaces that previously needed human escalation, meaning a handoff to a human support agent.

Clara Park, a software engineer on Sendbird's AI/ML team, described the customer base in an interview with Anthropic. The team deploys agents for companies like Mixpanel and for on-demand services across retail and travel. The conversations are high in volume and cover subscription changes, order support, and the kinds of edge cases that used to be passed to a person.

Park traced how the agents came to handle such work. The earliest ones were plain RAG chatbots. The industry then entered what she called a "deflection era," when the goal was to keep tickets away from human agents by letting AI resolve the simple ones. As models got better at tool calling, longer context, and reasoning through multi-step problems, Delight.ai's agents grew to cover the full lifecycle of a request.

Her example was a customer who arrives to change a plan, realizes that last month's bill included an overcharge, and also wants to update a payment method. The agent handles all three in one conversation.